**I'm new to Zoom's Cobrowse SDK and need to build the login token. What information has to go inside it?**

The token is a JWT (JSON Web Token), and the fields in its payload are called claims. The Cobrowse authorization reference in the partner-built Zoom plugin, from Anthropic's knowledge-work-plugins repository, lists six of them:

| Claim | Type | Meaning |
|---|---|---|
| `user_id` | string | Unique user identifier |
| `app_key` | string | Your SDK Key |
| `role_type` | number | 1 = customer, 2 = agent |
| `user_name` | string | Display name |
| `iat` | number | Issued-at timestamp |
| `exp` | number | Expiration timestamp |

Three claims are strings and three are numbers. Note that `role_type` belongs to the numeric group, so a customer is `1` and an agent is `2`.